An Owner at a board-game publisher has handed the developer a credential and said it will take care of certificates for linking Claude Enterprise to the rules-lookup MCP server. That credential is a setup token for an MCP tunnel, which lets the stack's setup component add a certificate authority (CA) through the tunnel certificate API, in beta.

From the Docker Compose deployment directory, run this and paste the token at the prompt:

```bash
(
  printf 'Setup token: '; read -rs API_TOKEN; echo
  export API_TOKEN
  docker compose run --rm -T -e API_TOKEN setup </dev/null
)
```

Setup writes its CA and the proxy's server certificate to `data/`, and it keeps any CA already there. Success shows as `init completed successfully` at the end of the log. After a failure, keep `data/`, correct the setup error, and run the command again. Revoke the token as soon as setup passes.